**`client.beta.messages.batches.create` with mixed request types**

`client.beta.messages.batches.create(requests=batch_requests)` submits a Message Batch from the Anthropic Python SDK's `beta` namespace, and the requests in the list need not be alike. The Claude Cookbook example of October 8, 2024 sends four kinds of Messages requests in one call: a simple question, an image analysis request, a request with a system prompt and a multi-turn conversation. The code below combines two of those kinds.

```python
import anthropic

client = anthropic.Anthropic()
batch_requests = [
    {
        "custom_id": "simple-question",
        "params": {
            "model": "claude-sonnet-5-5",
            "max_tokens": 1024,
            "messages": [{"role": "user", "content": "What is quantum computing?"}],
        },
    },
    {
        "custom_id": "system-prompt",
        "params": {
            "model": "claude-sonnet-5-5",
            "max_tokens": 1024,
            "system": "You are a helpful science teacher.",
            "messages": [{"role": "user", "content": "Explain gravity to a 5-year-old."}],
        },
    },
]
response = client.beta.messages.batches.create(requests=batch_requests)
```